Skills that a user has enabled in their Claude settings apply during cross-app tasks in the Claude for Microsoft 365 add-ins, meaning tasks in which Claude moves between Excel, PowerPoint, Word, and Outlook. Claude uses each Skill in the right app as the workflow proceeds. For example, a Skill that enforces a team's modeling conventions is used in Excel, while one that matches the team's slide template is used in PowerPoint.